# Questions from MCP-UI Developers About MCP Apps

MCP-UI is a community project for building Model Context Protocol apps on UI resources. Its architecture significantly informed MCP Apps, the extension standardized in SEP-1865 (created 2025-11-21). The answers below describe the design at the point it reached Final status; the current specification and its changelog cover later changes.

**Does the arrival of MCP Apps break my existing MCP server?**
No. The proposal is an optional addition to the core protocol, and existing implementations continue to work with no modification.

**My server returns its UI inside the tool result. Is that the MCP Apps pattern?**
That is the embedded-resources approach, which MCP-UI used when the SEP was written. The authors acknowledged that it is the more convenient option for server development. They still deferred it, citing gaps in performance optimization and challenges in reviewing the UI. MCP Apps instead has servers predeclare the UI under a `ui://` URI and reference it from tool metadata.

**What becomes of message types like tool, intent and prompt?**
Those belong to MCP-UI's custom message protocol, which SEP-1865 examined as an alternative before settling on MCP's JSON-RPC for communication between UI and host. The MCP-UI types can be translated to a subset of the proposed JSON-RPC messages.

**Where can I see working code?**
SEP-1865 names two reference implementations. The MCP-UI client and server SDKs (github.com/idosal/mcp-ui) support the patterns that the spec proposes. The modelcontextprotocol/ext-apps repository holds a prototype implementation written by Olivier Chafik.